Positions `A`, `B` and `C` are the three billing locations that the Claude API determines when a request mixes 1-hour and 5-minute prompt cache lifetimes (TTLs). `A` is the token count at the last cache hit in the prompt, or 0 when nothing hits. `B` is the token count at the last 1-hour `cache_control` block after `A`, and it equals `A` if there is no such block. `C` is the token count at the last `cache_control` block.